The skill named `software-engineering` is the one item included in Codetenet, a Claude marketplace plugin made by Kasadara Technology Solutions. Its description says that it reviews or improves software engineering decisions and code quality, drawing on established principles and laws. The skill is meant for use when a user requests things such as architecture evaluation, implementation planning, code review or debugging.